**`gen_ai.usage.input_tokens` on Anthropic SDK spans**

`gen_ai.usage.input_tokens`, on an Anthropic Python SDK OpenTelemetry span (beta; names can change), is a total. It equals `usage.input_tokens + cache_read_input_tokens + cache_creation_input_tokens` from the Messages API `Message` object. The cache attributes are therefore already inside it and must not be added again: `gen_ai.usage.cache_read.input_tokens`, `gen_ai.usage.cache_write.input_tokens`, `anthropic.usage.cache_creation.ephemeral_5m_input_tokens`, and `anthropic.usage.cache_creation.ephemeral_1h_input_tokens`. Output works the same way. `gen_ai.usage.reasoning.output_tokens` counts reasoning (thinking) tokens, which are part of `gen_ai.usage.output_tokens`.